Tomasz is building an internal tool that snapshots his company's Claude Platform organization configuration into version control and can write a saved version back. One organization-wide settings group is still missing, and he has been hunting for an ID to pass when reading it.

That group is the compliance settings resource, and reading it takes no ID. The Anthropic Python SDK offers two beta methods for it, where `client` is the SDK client and `params` holds the values to send:

```python
current = client.beta.organization.compliance_settings.retrieve()
changed = client.beta.organization.compliance_settings.update(**params)
```

`retrieve()` takes no arguments and sends GET /v1/organizations/compliance_settings. `update(**params)` sends a POST to that same path. Each call returns a `BetaComplianceSettings` object, so Tomasz can handle the snapshot he reads and the result of a write with the same code.